**EFS setup: where and in what parts**

For Enterprise Frontier Safeguards (EFS), a beta feature, the place to work is the Claude Console, which Claude Platform on AWS customers open from the AWS Console. There are three parts:

1. Add cloud resources, meaning your storage buckets and encryption keys.
2. Turn on EFS for a workspace.
3. Check your setup.

Some choices made along the way can't be undone, so planning comes before part one.